**The Reference Part of Anthropic's Warehouse Analytics Skill Template**

Anthropic's article "How Anthropic enables self-service data analytics with Claude," dated June 3, 2026, includes in its appendix a basic template for how the company creates the majority of its analytics skills. The skill is a written set of instructions for an agent that queries a data warehouse, and the published version uses bracketed placeholders where a team's own names would go. After a part on what the agent must know for every request and a part on how to carry out an analysis, the template closes with "PART 3: DATA REFERENCES & RESOURCES." That last part is divided in two: Knowledge Base Navigation and a Troubleshooting Guide.

Knowledge Base Navigation works as an index. Every business domain gets its own entry, a few dozen in total, and every entry names a reference file of the form `references/[domain].md`. The first entry in the template shows the full shape:

```markdown
### [Domain A] → `references/[domain_a].md`
- **Use for**: [kinds of questions]
- **Key tables**: [...]
- **Dashboards**: `references/[domain_a]_dashboards.json`
```

An entry can therefore state which kinds of questions the domain serves, list its key tables, and point to a dashboards catalog named on the pattern `references/[domain]_dashboards.json`.

The Troubleshooting Guide opens with a heading called "When Information Is Missing." Under it sits a single placeholder line:

```markdown
- [missing tables / access denied / outdated docs / unknown enum values → what to do]
```

The line names four situations: a table is missing, access is denied, the documentation is outdated, or an enum value (one of a field's fixed set of values) is unknown. The published template supplies no responses for these cases and only marks where the instructions for the agent belong.